**When is full internet access actually justified for a Claude Managed Agents cloud sandbox? Maintaining a host list feels like a chore.**

It is justified in one case: the agent must reach sites that you cannot list in advance. Cloud environments in Claude Managed Agents (beta) offer two values for the networking mode. `limited` restricts the sandbox to the hosts in `allowed_hosts`, with optional extra access for package managers and MCP servers, and it is the mode to use whenever you can name the destinations ahead of time. `unrestricted` gives the sandbox full outbound network access, with a general safety blocklist as the exception. Review the risks of unrestricted networking before you turn it on. If your agent calls a known set of hosts, list them and stay on `limited`.